For a service that takes a login name and password, the Claude Tag API (beta, limited to Claude Enterprise organizations) accepts a password as long as 8,192 bytes. The login name needs at least 1 byte and can't exceed 512. Breaking either bound returns status `400` without an error code. On a Bundle credential, these values go in the `password` and `username` fields of the `basic` type.